Richer context for Claude's sales work comes from connecting outside tools via MCP: a customer relationship management system (CRM), a call transcription platform, enrichment tools and chat. Connecting them is optional, because pasted notes, uploaded CSV files and a description of the situation also serve as input. Both routes are open to users of Sales, a plugin in the Claude marketplace.